**Design note: making Claude's output usable by a program**

A pipeline that consumes model output needs a predictable shape. The Claude Cookbook's Retrieval Augmented Generation (RAG) guide of July 2, 2024, written for Claude 3-era models, touches on three controls that bear on this.

**Tagged fields.** The guide's end-to-end evaluation uses a Claude model as a judge, which was Claude 3.5 Sonnet in the recorded run. The judge receives a Generated Answer and a reference Correct Answer and reports in fixed tags:

```xml
<content>
<explanation>The Generated Answer is partially correct but misses a critical piece of information. ...</explanation>
<is_correct>false</is_correct>
</content>
```

Free-form reasoning stays inside `<explanation>`, the true or false verdict sits alone inside `<is_correct>`, and `<content>` encloses the pair. A person can audit the reasoning while the accuracy count depends on the verdict.

**Prefilling for JSON.** Prefilling means writing the start of Claude's response in advance. According to the guide's evaluation output, prefilling with `{` makes Claude skip the preamble and output JSON directly. The response is more concise and easier for programs to parse. This statement dates from the Claude 3 era in which the guide was written.

**Temperature.** The evaluation output also describes the temperature parameter, which controls the randomness of a model's generation.

The three controls address different things. Tags separate the parts of a response, a `{` prefill removes the introductory text ahead of a JSON object, and temperature governs how random the generation is. A design that needs a machine-readable structure should reach for tags or the prefill, because randomness and format are separate concerns.